# Channel only: how Claude Tag works beside Slack guests

Claude Tag, the Claude app for Slack, has a setting named **How should Claude work in channels with guests**, with three values: **Restrict**, **Channel only** and **Full access**. **Channel only** suits channels shared with contractors, clients or agency partners. Claude stays available there, and the rest of the organization's setup stays out of the conversation.

The value works by cutting off inheritance. Claude Tag is configured per scope (the **Slack** page, a workspace or a single channel), and a channel can draw on setup from the scopes above it. While a guest is in the channel, Claude gets no bundles, connections, repositories or instructions from the workspace or the organization. What was placed on the channel itself survives: a bundle attached directly to it, a connection set directly on it, and its own instructions. A guest can have Claude use the connectors and repositories that still apply.

The environment changes too. The session runs on the standard environment instead of the one set on the scope, so the chosen environment's setup script, environment variables and network access level have no effect while the guest is present.

These limits depend on who is in the channel, and Claude decides which access applies at the moment a conversation starts. If the channel has no guest at that moment, the new conversation receives the same access that **Full access** would give.

One version condition applies. **Channel only** takes effect where the **New** Claude Tag version answers. On a scope still set to **Legacy (disabled)**, a channel that includes a guest is handled as **Restrict**, the value under which Claude doesn't reply to requests and posts a short notice when mentioned.